Cross-session messaging is a Claude Code feature that lets Claude send messages to your other sessions. Those can be sessions on your other machines, or your cloud sessions, which run on cloud infrastructure instead of on your own computer. It differs from Remote Control, where you are the one who continues a local session from claude.ai/code or the Claude mobile app.